Yuki, a design systems engineer, wants to publish her component library as something her studio can share, and she wants Claude to read a page that a partner company made public. Her Claude Code session has `DO_NOT_TRACK` set, which turns off fetching of Anthropic's feature flags, and both attempts fail.

Publishing a design system as an artifact is the job of `/design-sync`. With fetching off it is blocked, unless Claude Code is v2.1.334 or later and fetching was disabled through `DISABLE_TELEMETRY`, `DO_NOT_TRACK` or `CLAUDE_CODE_DISABLE_FEATURE_FLAGS`. Yuki's variable is on that list, so upgrading helps, as long as the other `/design-sync` requirements are met.

Her second goal has no such exception. Claude can't read another organization's public artifact while fetching is off, so she needs a session that fetches flags.